Before deciding on an integration that has been asked for in her university department's Anthropic organization, Helena wants to know who asked for it, so that she can talk to them about what they plan to do. So far she has sent a group email and waited for replies.

The Anthropic Python SDK can fetch that list directly. In its beta organization API, `client.beta.organization.connector_requests.requesters.list(directory_connector_id, **params)` lists the requesters of a connector request. Helena passes the request's `directory_connector_id` as the first argument. The call goes to GET /v1/organizations/connector_requests/{directory_connector_id}/requesters and comes back as a `SyncPageCursor[BetaConnectorRequestRequester]`, a page of `BetaConnectorRequestRequester` objects.

```python
requesters = client.beta.organization.connector_requests.requesters.list(
    directory_connector_id
)
```

In this snippet `client` is her SDK client.